**My understanding is that the Evals section of the single-agent-loop-kit plan gets filled in during step 1. Correct?**

Yes. In Anthropic's single-agent-loop-kit repository, the Evals section of the `skill/templates/PLAN.md` template is marked "Filled in during step 1", the step that ends with the main eval agreed and the baseline measured. It starts with a table of three columns:

```
| Eval | What it measures | What to do with it |
```

After the table there are fields for the main metric and for gaps noticed. Another field lists the chains with no task, and the template says that list comes from the script `chain_coverage.py`.